**Sorting an agent's tool calls before deferring their results**

Picture a Claude agent that uses an MCP connector tool, a server tool, the memory and computer use tools, and code that calls tools programmatically. None of those calls can get a "still running" answer followed by a later result. Neither can bash or text editor calls, which like memory and computer use are Anthropic-schema client tools. A `wait` call and a call returning `tool_reference` blocks are ruled out too. The Claude API's async tools feature applies only to custom tools that the request defines.